**We run Claude Code headless behind our own web interface. When it calls `AskUserQuestion`, can our UI collect the answer instead?**

Yes, through a PreToolUse hook. Claude Code 2.1.85, released March 26, 2026, let PreToolUse hooks satisfy `AskUserQuestion` themselves. The hook does this by returning `updatedInput` alongside `permissionDecision: "allow"`, so the response carries both fields together.

The release described the goal as enabling headless integrations that collect answers via their own UI, which is the setup you have. Your interface gathers the person's answer, and the hook returns `updatedInput` with the allow decision to satisfy the question. This needs Claude Code 2.1.85 or later, and `claude --version` shows what is installed.